Three prices for a machined shaft have come back to a procurement analyst: one as a PDF, one as a spreadsheet and one typed into an email. Each covers several order sizes, and one leaves out details that the others include. He has to put a choice in front of his buyer.

The `supplier-quote-request` skill in the Claude for Manufacturing plugin reads each returned bid into one common form, the supplier-bid shape, and lists every field that the supplier did not supply. It then compares the bids per quantity break, that is, at each order quantity quoted. The comparison is computed in code and carries source references, so he can see where the figures came from.

Claude then gives a recommendation with reasons. The decision stays with the buyer, and the skill records who decided and when.